Running critical work across people, AI agents, and business systems, all the way from plan to outcome, is what enterprises use Asana for, according to its Claude Marketplace listing. The phrase that the listing chooses for this role is "the operating system for human-agent teams." The marketplace entry places Asana in the category of agentic work management platform and states that Claude powers it.